**Questions and answers about Jump in the Claude marketplace**

*Who is Jump for?*
The Claude marketplace listing for Jump addresses advisors and financial professionals. Its tagline reads "Trusted AI for advisors & financial professionals", and the listing's description presents Jump as the #1 AI platform for that audience.

*What does the Jump connector let Claude see?*
Claude gets access to the user's meeting data, contacts and documents. This is the same data that is already visible to the user in Jump.

*Can Claude reach data outside the user's account?*
All access through the connector is scoped to the user's authenticated Jump account.

*Could Claude alter a record in Jump?*
The connector is read-only. Claude does not create, change or delete anything through it.

*How many tools does the connector provide, and what are they called?*
There are nine, listed here in alphabetical order:

- `jump_get_document_content`
- `jump_get_meeting_content`
- `jump_list_documents`
- `jump_list_meetings_beta`
- `jump_search_jump_contact`
- `jump_search_meeting_participants`
- `jump_search_meetings`
- `jump_semantic_document_search`
- `jump_semantic_meeting_search`

*Do any of the tool names stand out?*
One tool, `jump_list_meetings_beta`, has "beta" in its name, and it is the only one of the nine that does. The contact tool repeats the product name, so its exact spelling is `jump_search_jump_contact`. Two tools have "semantic" in their names, `jump_semantic_document_search` for documents and `jump_semantic_meeting_search` for meetings.